**How to enable Design and Slides and add a brand design system in Claude Desktop on third-party (3P)**

Design and Slides are features for making designs and slide decks with Claude. This guide covers switching them on for an organization that uses Claude Desktop on third-party (3P) and then giving Claude the organization's brand.

**Part 1: Turn the features on (admin)**

1. Open the Enterprise Admin Console.
2. Go to Organization settings > Desktop 3P > Capabilities.
3. Turn on Artifacts.
4. Then turn on Design, Slides, or both.

These steps enable the features for the organization's users.

**Part 2: Prepare a design system**

A design system, in this context, is a folder that holds a brand's colors, type, logos, and rules. Giving one to Claude makes the designs and decks it produces follow that brand. Gather those four kinds of material into a folder.

**Part 3: Get the design system to Claude**

There are two routes, and which one applies depends on the person's role.

- An admin can share a design system with the organization by distributing it as a plugin.
- A user can add a design system of their own in Settings > Design systems.

The two settings locations in this guide serve different purposes. Organization settings > Desktop 3P > Capabilities, in the Enterprise Admin Console, is where an admin enables Artifacts, Design, and Slides. Settings > Design systems is where users add their own design systems.